**Q: Does ZDR cover Claude Managed Agents? I figured a session's transcript disappears once the agents finish.**

It doesn't disappear. Sessions in Claude Managed Agents (beta) are stateful resources, and a session's transcript persists until you delete it. The agents finishing their work isn't what removes it; your deletion is.

As for ZDR (zero data retention), Claude Managed Agents is not eligible. One exception exists: self-hosted Managed Agents under Legacy ZDR. Outside that combination of self-hosting and Legacy ZDR, treat Managed Agents as not ZDR-eligible, and delete transcripts yourself when you want them gone.